Release manager Anselm would like sessions to push builds to the same AWS account where his company's self-hosted Agent Proxy for Claude Code runs, so he drafts a policy that lets the proxy's own AWS identity deploy code and restart instances there.

That policy crosses the compute limit. The proxy's cloud identity must not have rights to change VMs, read disks, or deploy or run code in any account or project that hosts the proxy, a runner, or the orchestrator. The limit extends to any account or project that has the proxy's cloud identity or its secrets. It applies on both AWS and Google Cloud, and it matters because, by default, sessions can make the calls that identity has permission for on the hosts listed in its secrets file entry. Anselm removes those rights before adding the entry.